**Quick check: which keys go in the hash version of `agent:` for a Claude Managed Agents session in Ruby? I remember `id` and forget the rest.**

There are three: `type`, `id` and `version`. The `type` key is set to the string `"agent"`. The other two come from the object that `client.beta.agents.create` returned, with `agent.id` supplying `id` and `agent.version` supplying `version`. In a call to the Anthropic Ruby SDK's beta sessions API, it reads like this:

```ruby
session = client.beta.sessions.create(
  agent: {type: "agent", id: agent.id, version: agent.version},
  environment_id: environment.id,
  title: "Quickstart session"
)
puts "Session ID: #{session.id}"
```

The agent has to exist before this call. If you don't want the hash, the parameter also accepts the plain ID, written `agent: agent.id`.